**Q: When Anthropic's Small Business plugin chains two skills, isn't it always best for both steps to share one revenue figure?**

Only when both steps measure the same thing. The plugin's chain-seams guide says passing a figure along so "both halves steer by one number" is right in that case and catastrophic otherwise. Its example is a roaster with four cafés and a wholesale book. For Q2 2026, QuickBooks shows USD 971,794 for the whole company, while Shopify shows USD 23,653 online, 2.4% of the business. Hand the QuickBooks total to a growth skill and ad spend is measured against revenue the ads could not have produced. A campaign with a real 4.7× return reports 194×, a fictional number that the owner then uses to set next quarter's budget.